**Why stream events can't be deserialized one at a time**

When a Java application streams a Claude structured outputs response, the JSON arrives spread across stream events, and deserialization has to wait for the full response. The Claude Java SDK handles this in two stages. First, the JSON strings are gathered from the stream into an accumulated `Message`. Second, that message is converted to a `StructuredMessage`, and the JSON is deserialized into the application's class automatically. The class for both stages is `MessageAccumulator`, and the conversion call is `MessageAccumulator.message(Class<T>)`.